**We run Claude for M365 on a third-party platform, with no Claude account sign-in. I restored the pre-update store on a Windows PC, and some old chats still aren't listed. Why?**

Two possible causes involve the identity that the conversations were saved under.

* **A per-installation identifier.** The Microsoft 365 update gave the add-in a new local storage with a new identifier. Conversations saved under the old one remain on disk, but the add-in doesn't list them.
* **The Entra ID sign-in.** If Office hasn't supplied that sign-in since the new local storage was created, those conversations stay hidden. They appear once Office supplies it. An Office build without nested app authentication never does.

Conversations saved under a different connection, such as an earlier gateway URL, can also stay unlisted.